To send an end customer to Anthropic's Verification Portal so they can link their user profile, you need a URL generated for that profile. On the Claude API, request the `enroll_end_user` action type and read the link from the result's `url`. The Python SDK call looks like this:

```python
client = anthropic.Anthropic()
action_url = client.user_profiles.action_urls.create(
    "uprof_011CZkZCu8hGbp5mYRQgUmz9",
    action={"type": "enroll_end_user"},
)
link = action_url.url
```

The endpoint behind it is `POST /v1/user_profiles/{id}/action_urls`, with `{id}` as the profile ID. It isn't the one to use on Claude Platform on AWS or on Microsoft Foundry.